Rafaela is writing a Ruby tool that reports weather alerts, and she has two audiences. The language model needs readable sentences, while a dashboard application wants clean fields it can use without parsing prose. She has been thinking about shipping two separate tools.

One tool is enough. In the Model Context Protocol (MCP) Ruby SDK, a tool hands back both forms in a single `MCP::Tool::Response`:

```ruby
MCP::Tool::Response.new(
  [{ type: "text", text: text }],
  structured_content: { alerts: alerts }
)
```

The first argument is called `content`, and it carries the text that the model reads. The `structured_content` keyword carries the same data as JSON, which applications can use directly. That JSON matches the output schema the tool declares with `output_schema`, so Rafaela shapes her `alerts` list to fit it.